A garage-sale pricing helper has four messages in its Python `history`: an opening question and answer, then a haggling exchange with Claude's thinking. The developer wants only the opening shrunk.

Claude API compaction (beta) summarizes the messages you send it, so slice the list. Here `common` holds settings shared by every call:

```python
common = dict(
    model="claude-fable-5-1",
    system="You price secondhand goods.",
    betas=["compact-2026-09-04", "thinking-binding-controls-2026-08-01"],
    thinking={"type": "adaptive", "block_binding": {"prefix_mismatch_behavior": "error"}},
)
summary = client.beta.messages.create(
    **common, max_tokens=16000,
    messages=history[:2], compaction={"type": "summarize"},
)
if summary.stop_reason != "compaction":
    raise SystemExit(f"No summary: {summary.stop_reason}")

history = [
    {"role": "assistant", "content": summary.content},
    *history[2:],
    {"role": "user", "content": "What's my lowest price?"},
]
third = client.beta.messages.create(**common, max_tokens=8192, messages=history)
print(len(third.input_transformations or []))
```

Any other stop reason means no summary was written. A printed 0 shows that the kept thinking held on Claude Fable 5.1. The earlier turns must have used the same `system`.